The Job Post Structure Guide, a reference file in the job-post-builder skill of Anthropic's Small Business plugin, includes a wording tip for the Required list of a job post. It advises writing "experience with" instead of "expertise in" where possible. The reason the guide gives is that the first phrase is less intimidating to candidates and still accurate.